# Worked example: one prompt under three Inference hooks settings

An employee at a Claude Enterprise organization types a prompt. What happens next depends on how an Owner or Primary owner has configured Inference hooks, a feature offered to Claude Enterprise organizations only. The feature runs as a verdict round trip: whatever the organization selected for checking (prompts and tool calls by default) travels to the organization's AI security server, and an allow or deny verdict travels back before Claude processes the content.

Suppose the server would answer this prompt with a deny.

1. **Enforce verdicts** is off. No round trip occurs. The server is not contacted, and the prompt is not inspected.
2. **Enforce verdicts** is on, with **Mode** set to **Shadow mode**. The server receives the prompt and returns its deny, and the deny blocks nothing.
3. **Enforce verdicts** is on, with **Mode** set to **Allow the request** or **Block the request**. The deny blocks the request.

In the second and third cases, the component on the receiving end is the one a developer writes when developing an Inference hooks integration. Inference hooks define the format of both legs of the trip, so the server reads the incoming check according to the request schema and shapes its answer according to the verdict schema.

Schema handling is only part of that work. The server also verifies the signature on each incoming request, and the developer accounts for the operational semantics of Inference hooks. One operational behavior affects this example directly: sustained failures attributable to the server trip a circuit breaker. While it is tripped, the prompt is not sent for a verdict, and the **Failure handling** choice decides its outcome. With **Block the request** selected, the employee stays blocked until the breaker resets.